**Q: So if every section of my business pulse is green or yellow, the overall status can't be red, right?**

It can. Normally the business-pulse skill in Anthropic's Small Business plugin sets the overall status to the worst section status, so all green with one yellow rolls up to yellow. There is one override. If any individual risk names a specific customer, has a dollar amount, and has a deadline within 7 days, the overall status becomes red regardless of section colors. All three elements need to be present in that risk for the override to apply.